**How to handle a Claude refusal with the Python SDK**

A refusal is a Claude Messages API response in which a safety classifier declined the request, leaving no answer or an incomplete one. Handling it takes three steps.

1. Read `stop_reason` before touching `content`. The value `"refusal"` marks a declined request.
2. Throw away whatever partial output arrived.
3. Show the user the `explanation` from `stop_details`, or your own message.

The following Python code applies those steps to a request for Claude Opus 5.6:

```python
client = anthropic.Anthropic()

response = client.messages.create(
    model="claude-opus-5-6",
    max_tokens=1024,
    messages=[
        {
            "role": "user",
            "content": "How do I prevent buffer overflows in C?",
        }
    ],
)

if response.stop_reason == "refusal":
    details = response.stop_details
    explanation = details.explanation if details else None
    print(explanation or "This request was declined.")
else:
    for block in response.content:
        if block.type == "text":
            print(block.text)
```

Two guards sit in the refusal branch. The expression `if details else None` covers a response without `stop_details`. The `or` in the `print` call covers an explanation that is null, which can happen because `explanation`, like `category`, is allowed to be `null`. In the other branch, the loop prints `block.text` only for blocks whose type is `"text"`.

Streaming adds one more case. A streamed response can be refused after some text has already appeared on the user's screen, so a streaming app needs handling for these streaming refusals too. The rule about discarding partial output is the reason to plan for it: by the time the refusal arrives, the interface may already be displaying the text that should be dropped.